When several sub-agent calls each read a different document and their results are displayed together, the numbers need a label that keeps them attached to their origin. An XML wrapper naming the quarter did this job in a sample run over Apple's fiscal 2023 earnings PDFs: one Claude Haiku 5.5 extraction was enclosed in `<info quarter="Q2">…</info>`, and the next began with `<info quarter="Q1">`. That run belongs to "Using Haiku as a sub-agent", a Claude Cookbook recipe published March 13, 2024.